**Review Notes: Four Mistaken Assumptions About EFS Eligibility**

Enterprise Frontier Safeguards (EFS) is an Anthropic program in beta that a company using Claude can apply for, including from a software vendor's link. Each assumption below is incorrect and is followed by the actual rule.

**"A Business Associate Agreement (BAA) with Anthropic allows protected health information (PHI) under EFS."** The BAA makes no difference to this condition. On Claude Platform, only organizations that don't process PHI gain EFS access by accepting the terms. An organization with HIPAA readiness enabled is also unable to get EFS.

**"A company with a BAA can use EFS on a cloud platform instead."** With a BAA in place, EFS is not currently available on Amazon Bedrock or on Claude Models on Google Cloud (Google managed).

**"A company with a BAA and Legacy Zero Data Retention (ZDR) should declare its existing organization free of PHI."** A company with both should not make that confirmation. The rule applies in the Verification Portal, Anthropic's site for applying to programs, and it applies equally to a confirmation given through the account team. The correct path is to use EFS in a new organization.

**"EFS works alongside every Anthropic access program."** Some access programs can't be combined with EFS. The applicant should give the Anthropic account team or Anthropic support a list of the programs that its organizations use. The Cyber Verification Program is one that can be used together with EFS.